A law firm's developer builds a monthly spending dashboard, and the partners complain that every line reads like `claude_proj_01KGp4eZNug9ri4kE35RSppq`. They want to see "Contract review" there.

This is expected. A Usage and Cost Analytics API report grouped by claude.ai project (in beta, for Claude Enterprise organizations with access to project tags) lists each project by ID and carries no names. The names come from a second call, to the Claude Enterprise Analytics API, and the ID's prefix decides which endpoint to use:

- `claude_proj_`: call Get Chat Project Usage.
- `chan_`, which marks a project in the new projects experience: call Get Project Usage.

The developer needs no extra credential, because both lookups take the same Analytics API key that fetched the cost report. If the dashboard shows both prefixes, it calls both endpoints and reads `project_name` from each response.